**How to cache tool definitions and a system prompt in a Claude request (Python)**

Prompt caching lets Claude reuse earlier processing work, and a cache breakpoint (a `cache_control` field) marks how far into the request the cached portion extends. Breakpoints work on more than message text. System prompts and tool definitions accept them too, and these two are the most common places to cache because they seldom change from one request to the next.

**Step 1. Mark a tool.** Add `cache_control` to a tool's schema. Here it goes on the last tool in the list. The first two entries are schema variables defined elsewhere, and `{ ... }` stands for the full input schema.

```python
tools = [
  add_duration_to_datetime_schema,
  get_current_datetime_schema,
  {
    "name": "set_reminder",
    "description": "Sets a reminder...",
    "input_schema": { ... },
    "cache_control": {"type": "ephemeral"}
  }
]
```

**Step 2. Mark the system prompt.** Write `system` as a list containing a text block, and put the field on that block.

```python
system = [
  {
    "type": "text",
    "text": "You are a senior software...",
    "cache_control": {"type": "ephemeral"}
  }
]
```

**Step 3. Check what each marker covers.** Before reaching Claude, the parts of a request are joined in a fixed sequence: tools, then system prompt, then messages. The breakpoint on `set_reminder` covers all three tools and stops there, leaving out the system prompt and the messages. Step 2 is what extends caching through the system prompt.

**Step 4. Count the markers.** One request may hold at most four breakpoints. This setup spends two, so two remain for message blocks. Choose their positions according to which parts of the application's requests change and which stay fixed.